**Why SEP-2468 reuses `iss` from OAuth and OpenID Connect**

SEP-2468, a Model Context Protocol (MCP) proposal created on 2026-03-25, extends the `iss` (issuer) value to MCP authorization responses. That value is already used in OpenID Connect and in JWT-based token validation. The proposal considered adding MCP-specific issuer binding fields and rejected them in favor of established OAuth/OIDC mechanisms. Reuse lets MCP draw on existing ecosystem knowledge and tooling, avoids MCP-specific security mechanisms, and gives deployments clear, auditable security.